**Listing Claude Tag Slack workspaces from the command line**

*I'm new to this and just want to see which Slack workspaces our organization has set up for Claude Tag. Could someone give me a curl command to start from?*

Use List Slack Workspaces, a beta method of the Claude API. This request calls it:

```bash
curl https://api.anthropic.com/v1/organizations/claude_tag/slack_workspaces \
    -H 'anthropic-version: 2026-10-21' \
    -H 'anthropic-beta: experimental-claude-tag-2026-10-21' \
    -H "Authorization: Bearer $ANTHROPIC_API_KEY"
```

It is a GET to `/v1/organizations/claude_tag/slack_workspaces` with three headers: the API version, the Claude Tag beta name, and your API key, taken from the `ANTHROPIC_API_KEY` environment variable. The example passes no query parameters, so a page holds up to the default of 20 workspaces, newest first.